A theater's stage manager asks an assistant to set a lighting cue, queue a sound effect and lower a backdrop. Only the lighting request shows up, and the streaming interface keeps a spinner running on the second.

This assistant runs `claude-opus-5-6` on the Claude API with strict tool use, meaning `strict: true` on each tool so inputs follow the tool's schema. The symptoms point to an early stop. When a response ends early, a strict call that doesn't match its schema is left out, and the calls after it go too. On a stream, that call's block can remain open, so interface code shouldn't count on it closing.

The developer should read `stop_reason` before acting and run tools only when it is `tool_use`. With any other stop reason, even the lighting call stays unexecuted.